Lena's Claude Code plugin runs a shell script after tool use to post a note to her team's service. The script needs the token each user entered when enabling the plugin, and she has been asking colleagues to export it by hand in their shell profile.

That step is unnecessary. Claude Code exports every option from the plugin's `userConfig` (the values it prompts users for) to hook processes as an environment variable. The name is `CLAUDE_PLUGIN_OPTION_<KEY>`, with the key in uppercase. An option called `api_token` therefore arrives as `CLAUDE_PLUGIN_OPTION_API_TOKEN`, and `api_endpoint` arrives as `CLAUDE_PLUGIN_OPTION_API_ENDPOINT`.

Inside the script that her shell-form hook runs, she reads it directly:

```sh
token="$CLAUDE_PLUGIN_OPTION_API_TOKEN"
```

Not every component gets this variable. Monitor processes and an MCP `headersHelper` don't receive option values this way.